**Q: Am I right that the Clear Street Studio connector for Claude has some securities lending coverage, like locates?**

You're right. Securities lending is one of the areas that the Clear Street Studio connector covers, and it lets you check three things from Claude: locate orders, available inventory and the easy-to-borrow list. The connector's listing in the Claude marketplace gives a sample question that touches two of them: "Is TSLA on the easy-to-borrow list, and what locates do I have open?" Related names in the connector's tool list are `studio-public-api.get_locate_order` and `studio-public-api.get_inventory`.